Priya runs sales operations at a software company. Her team already uses AI to draft account notes, but the AI knows nothing about which companies are currently shopping for a product like theirs or what customers write in reviews. She wants that kind of signal to reach the AI directly.

The G2 MCP server addresses this. It is listed as a plugin on the Claude marketplace under the tagline "Bring real buyer signals into AI workflows." According to that listing, the server brings real-time Buyer Intent and review insights from the G2 platform into AI workflows. Buyer Intent is G2's term for its buyer signals, and the listing describes the data as first-party buyer data.

To start, Priya opens the G2 listing at https://claude.com/marketplace/plugins/g2 and uses its "Add to Claude" link, which opens in a new tab.